# Questions a faculty member might ask about AI Fluency for students

A lecturer considering whether to mention the Claude Academy course AI Fluency for students to a class will want to know who made it, on what terms, and for what purpose.

**Who developed it?**
Anthropic developed it in a long partnership with two professors: Joseph Feller of University College Cork and Rick Dakan of Ringling College of Art and Design.

**What is it based on?**
Its basis is The AI Fluency Framework, whose authors are Dakan and Feller.

**Who holds the copyright, and what license applies?**
The copyright notice is dated 2025 and names Rick Dakan, Joseph Feller and Anthropic. The course is released under the CC BY-NC-SA 4.0 license.

**Did anyone else support the work?**
Yes. Ireland's Higher Education Authority supported it in part, through the National Forum for the Enhancement of Teaching and Learning.

**What problem does it address for students?**
It takes on a fundamental question that students face, phrased in the first person: how can I use AI to genuinely enhance my learning and career success without compromising my own growth and integrity?

**Can students earn anything by finishing?**
A learner who finishes the course has the opportunity to take a final assessment and earn a completion badge.